A freelance contractor works for three clients, and each keeps its code on a different hosting service: one on GitHub, one on GitLab and one on Bitbucket. She would like to use Anthropic's Engineering plugin, from the knowledge-work-plugins repository, across all three jobs and asks which of them it accounts for.

All three appear in the plugin's Source control category, which plugin files refer to with the placeholder `~~source control`. GitHub is the MCP server that comes included with the Engineering plugin. GitLab and Bitbucket are listed as other options, not as included servers.

The placeholder means whatever source control tool the user connects, and any MCP server in that category works. For the GitHub client she can rely on the included server; for the other two clients she connects a GitLab or Bitbucket MCP server herself.